**Q: I keep several repos in one parent folder that isn't itself a git repo, and I dispatch Claude Code background sessions from there. Deleting them used to be refused every time, and so was removing some finished sessions. Was that fixed?**

Claude Code v2.1.214 fixed both refusals. A session dispatched from a non-git directory, such as your multi-repo workspace folder, that then entered a worktree became deletable from agent view (`claude agents`, in research preview), provided the worktree itself belonged to a git repository. Cleanup was resolved from the worktree instead of from the directory you dispatched from.

In the same release, a completed session could be removed with `claude rm` or from agent view after the background service had gone idle.